Zoom RTMS audio options are numeric codes, listed in the media-types reference of the partner-built Zoom plugin for Claude. The sample rate is 8kHz (0), 16kHz (1), 32kHz (2) or 48kHz (3). The codec is L16/PCM (1), G.711 (2), G.722 (3) or Opus (4). Channels are mono (1) or stereo (2), and the data option is mixed (1) or multi-stream (2). A send rate of 20ms is recommended. One restriction is marked as important: stereo is supported only with the Opus codec.